**Q: What does a scripted video prompt look like in the QuickDesign skill?**

The QuickDesign skill, in the quickdesign plugin of the anthropics/claude-plugins-community repository, gives Claude this pattern:

```
@Image1 in the same setting. Standing at the kitchen counter.
The person says: "<full script verbatim>".
No music score. No subtitles or on-screen text.
Vertical 9:16 format.
```

`@Image1` refers to the reference image, and the first line describes the setting. The second line carries the user's script word for word as quoted speech, with the gender-neutral subject `The person`. The third line rules out a music score, subtitles and on-screen text, and the last line asks for vertical 9:16 format.